**How injected text can outlast a Managed Agents session**

Imagine a Claude Managed Agents agent that fetches a web page containing hidden instructions. If the injection succeeds, harmful text could be saved to the agent's memory store, the beta feature that carries documents between sessions. Future sessions would take that text in as trusted memory. User-supplied prompts and output from third-party tools are untrusted inputs that pose the same danger. The path is open without any extra configuration, because a store's `access` setting is `read_write` unless you choose otherwise.